**Ambiguous descriptions: a cause of tool mix-ups in the Claude API**

Description ambiguity is the likely cause when Claude, given several tools through the Claude API, calls tool A although the developer wanted tool B. A tool's description is the text that explains the tool to Claude. The remedy is to sharpen each description so that the tools differ by when to use them, not only by what they do. For example, two tools that both "search records" can each name the situation that calls for them: one for open orders, the other for archived orders.